The `update` skill in Anthropic's productivity plugin (anthropics/knowledge-work-plugins) includes a step called "Triage Stale Items." Claude reviews the Active tasks in `TASKS.md`, the plugin's markdown task list, and flags three kinds: tasks whose due dates are in the past, tasks that have been in Active for 30+ days, and tasks with no context, meaning no person and no project. Each flagged task is put to the user with three choices: mark it done, reschedule it, or move it to Someday.